Some values in the "Ship Your First Managed Agent" workshop, namely model constants, mount paths and the beta header, cannot be looked up, so Claude Code takes them from comments on the stub functions, which also spell out exact call shapes. Building a part sometimes touches earlier code: `setup_agent()` gains a roster, `start_session()` gains memory resources, and a second skill is added. Beyond those named additions, only the current part's functions get implemented. The workshop's CLAUDE.md lays out this procedure for working on `agent.py`.